After recording a lecture, a university teaching assistant wants two things from it: the spoken words written out, and captions that students can switch on while they watch. She wonders how to hand over the recording and whether captions arrive automatically.

With Pagespool's Video to Text plugin for Claude, there are two ways to supply the video. She can attach it, or she can link to the file. The plugin's normal output is a transcript with times and speakers, given in the chat or as a file. Subtitles are a separate result that comes only on request; the marketplace listing says, "Subtitles too, if you ask for them." Since she wants captions as well as the transcript, she needs to say so explicitly when she attaches or links the lecture.